# Worked example: one request, two tool calls with the Claude API

The Claude Academy course "Building with the Claude API" builds a Python reminder system and offers Claude three tools, which are application functions that Claude can request. `get_current_datetime` supplies the present date and time, `add_duration_to_datetime` performs date arithmetic, and `set_reminder` creates a reminder.

**The input.** To check that multiple tools work together, the course sends a prompt that requires more than one tool: "Set a reminder for my doctors appointment. Its 177 days after Jan 1st, 2050." The prompt gives a starting date and an offset rather than a final date, which forces a calculation before the reminder can be set.

**What happened in the course's run.**

1. Claude began by explaining what it needed to do.
2. It requested `add_duration_to_datetime`, and the tool result was "Monday, June 27, 2050 12:00:00 AM".
3. It then requested `set_reminder` for that date, and the function printed:

```text
Setting the following reminder for 2050-06-27T00:00:00: Doctor's appointment
```

The two calls came in sequence, with the date from the first becoming the date used in the second.

**The resulting history.** Inspecting the conversation afterward shows four kinds of entries:

- the user message carrying the request;
- an assistant message holding both text and tool use blocks;
- tool result messages, which carry the output of the tools;
- follow-up assistant messages.

Reading these entries in order shows which tool Claude asked for at each point and which result it received before its next message.